A counselor at a small business workshop helps first-time owners set up their bookkeeping. She wants a number showing how often beginners who start with an AI assistant get as far as linking their bank, and how quickly.

Anthropic published one such figure for the QuickBooks in Claude plugin, which it built in partnership with Intuit. On December 8, 2026, Anthropic reported that among customers new to QuickBooks who start in Claude, 62% connected a bank account in their first week. The figure has limits that the counselor should repeat when quoting it: it covers only customers new to QuickBooks who start in Claude, and it counts the first week. Connecting bank accounts and cards is the step the plugin helps with after walking a new user through creating a QuickBooks account.